**Q: Xweather API & Maps plugin: does the MapsGL support go beyond JavaScript? We have an Android app.**

Yes. The Xweather API & Maps plugin in the Claude marketplace supports work with three MapsGL SDKs (software development kits), and Android is one of them. The other two are the JavaScript SDK and the SDK for Apple platforms. MapsGL is one of the Xweather products that the plugin covers, and the listing puts the SDK support this way: "work with the MapsGL JavaScript, Apple-platform, and Android SDKs." A team with an Android app can use the plugin for the MapsGL Android SDK, and the same plugin applies to projects that use the JavaScript or Apple-platform versions.